**Trust level of a Claude Desktop bootstrap server**

A bootstrap server, the organization-hosted HTTPS endpoint that hands Claude Desktop each user's configuration, is fully trusted by the app. Its response can set inference credentials, the egress allowlist, MCP servers, and every other key in the published response schema. Treat a compromise of this endpoint as a credential compromise. In practice, restrict who can deploy it, log every response it sends, and harden it as you would any secrets-issuing service.